Kwame maintains a small wrapper that starts Claude agents for two business units, one on AWS and one on Google Cloud. His configuration has a single "workspace" field, and he assumed the wrapper could place it in the same spot for both clouds.

The two platforms put it in different places. In the curl examples for Create Session, the beta Claude Managed Agents endpoint POST `/v1/sessions`, Google Cloud (Anthropic managed) carries the project ID, the `global` location and the workspace ID in the URL path and sends no `anthropic-workspace-id` header:

```bash
https://claude.googleapis.com/v1/projects/$ANTHROPIC_GOOGLE_CLOUD_PROJECT/locations/global/workspaces/$ANTHROPIC_GOOGLE_CLOUD_WORKSPACE_ID/invoke/v1/sessions
```

Claude Platform on AWS puts the region in the hostname and sends the workspace ID as a header:

```bash
https://aws-external-anthropic.$AWS_REGION.api.aws/v1/sessions
-H "anthropic-workspace-id: $ANTHROPIC_AWS_WORKSPACE_ID"
```

Kwame gives the wrapper two branches, one that builds the Google path and one that adds the AWS header.